Two siblings run a home-cleaning company. One keeps raising the ad budget, although each new inquiry costs more than before. The other sees plenty of inquiries arriving but fewer turning into jobs, and blames the ads.

The growth-pulse skill in Anthropic's Small Business plugin gives Claude a reading for each pattern. According to the skill, spend rising while cost per lead also rises means the channel is "saturating, not scaling." Cost per lead is the amount spent for each new prospective customer.

The second pattern involves win rate, the share of deals that are won. The skill says strong lead volume with a falling win rate points at lead quality or response speed, not at marketing. Growth-pulse can check related numbers where the tools are connected: win rate and lead source come from HubSpot, and inquiry response times come from Gmail or Microsoft 365.